At 09:00 UTC a flash sale floods a sneaker shop's Claude-powered sizing assistant with questions. At 09:12 the on-call developer requests minute-level figures from `/v1/organizations/usage_report/messages` with `bucket_width=1m` and gets nearly empty rows for minutes that were obviously busy.

This endpoint belongs to the legacy Usage and Cost API, which serves Claude Console organizations. Its usage data typically appears within about 30 minutes after an API request completes, and sometimes later than that. A time bucket, the fixed interval into which usage is aggregated, can be returned as soon as it ends, yet one that ended in the last 30 minutes or so may be empty or only partly filled until its usage arrives. The developer should treat those recent minutes as unsettled and query the same range again later before concluding anything about the spike.